Trust domains in Idira Secure Workload Access each come with their own issuer URL and their own signing keys. For Workload Identity Federation with the Claude API, the consequence is a one-to-one setup: register a federation issuer for every trust domain. An organization with three trust domains whose workloads call the API therefore creates three federation issuers.